**Where do teams forget to look for eval cases?**

*I'm new to this and building an eval for a Claude-based meeting summarizer. Production logs aren't an option for us because we never stored any.*

Look at what people complained about. Bug reports, support tickets and "this went wrong" examples are often the most valuable eval inputs for a Claude app, precisely because someone cared enough to complain about the result. A ticket saying the summarizer dropped an action item gives you an input worth testing after every change.

Ask around for a channel or tracker where these reports collect. In the order of preference for input sources, complaints come second, right after production transcripts or logs and ahead of hand-written or synthesized examples, so they are your next stop.